**Early failures in a Zoom Contact Center web integration**

The Zoom plugin, a partner-built Claude plugin in Anthropic's knowledge-work-plugins repository on GitHub, includes a troubleshooting guide for Contact Center web integrations. Three of the problems it covers have something in common: a piece that the page depends on is not available when the code expects it.

The first is a widget that never appears. The guide attributes this to a Content Security Policy (CSP) or a domain allow-list that blocks script or network access. Its remedy has two parts, and they live in different places: update the CSP headers, and update the domain allow list entries in the Marketplace.

The second problem concerns timing. Code may reach for the SDK object `zoomCampaignSdk` and find it undefined. According to the guide, this happens when calls are made before the readiness event has fired. The event is named `zoomCampaignSdk:ready`, and SDK methods should be called only after it has occurred.

The third involves a request header called `x-zoom-app-context`, which the guide refers to as the app context header. In a progressive web app (PWA), this header can be missing, because the PWA path does not provide it consistently. Instead of relying on it, the guide directs developers to use `getAppContext()` together with a token decryption flow on the backend.

Each fix therefore addresses a different kind of absence. Blocked access is corrected in configuration, an undefined SDK object is corrected by changing when the code runs, and a missing header is corrected by switching to `getAppContext()` and backend decryption.